**Q: What does `client.files.upload` want for its `file` argument in TypeScript, and what comes back?**

With the Claude Files API in the TypeScript SDK (0.119.0 or later, no beta header), wrap a read stream with the `toFile` helper, which is exported from `@anthropic-ai/sdk` alongside the default `Anthropic` client. Await `toFile` and give it the file's type in the third argument:

```typescript
import Anthropic, { toFile } from "@anthropic-ai/sdk";
import fs from "fs";

const client = new Anthropic();

const uploaded = await client.files.upload({
  file: await toFile(fs.createReadStream("report.pdf"), undefined, {
    type: "application/pdf",
  }),
});

console.log(uploaded.id, uploaded.size_bytes);
```

The returned object includes `id`, the file ID that you later pass as `file_id` in Messages API content blocks, and `size_bytes`, the file's size in bytes.